The scopes on a Compliance Access Key, such as `read:compliance_user_data` or `delete:compliance_user_data`, cannot be edited once the key exists. They are immutable, so none can be added and none removed. Changing what an integration may do in Claude's Compliance API means replacing its key, in this order: create a new key with the scopes you want, then delete the old one.